Eager to show progress, a developer at a comic-lettering service starts by trying to flag certain studios as approved for no-retention handling. Nobody has screened the studios yet, and all requests still travel together.

Flagging belongs at the end. On Claude Platform, offering zero data retention (ZDR) to a platform's own customers, known as end customers, follows this order on the models that the eligibility check covers:

1. Check the end customers against Anthropic's criteria. One way is to match them against Anthropic's eligibility list on the platform's own systems.
2. Separate eligible traffic from other traffic.
3. After creating user profiles, mark the eligible end customers.

So the developer first works out which studios qualify, next splits their requests from the rest, and marks studios only when their user profiles exist.